A subagent in a Claude Managed Agents (beta) multiagent session is not limited to one session thread. The primary thread's agent can call multiple copies of the same subagent, and doing so creates multiple threads associated with one `agent`. A list of the session's threads can therefore show the same `agent` on more than one thread.